In Claude Desktop v2.31226.0 (2026-10-08), an administrator of a third-party deployment could find Allow Chat, Allow Cowork and Advanced file analysis missing from the Setup window, with one "Chat and Cowork unified retention period" governing both retention periods. The hidden values were preserved, though `chatTabEnabled`, `coworkTabEnabled` and `chatAdvancedFileAnalysisEnabled` stopped mattering in that state. The cause was the Unified Claude (beta) key, which merges Chat and Cowork and which the release exposed under Allowed surfaces through the switches "Opt into the new Chat and Cowork unified view" and "Chat and Cowork unified view". That key is `desktopHome`, and these effects lasted while it was set.